At a veterinary clinic, a waiting-room tablet lets owners find a checkup slot and book it. The calendar provider exposes many more actions than those two, and so far the developer has relied on a system-prompt sentence asking Claude to ignore the others.

An allowlist is the firmer option. In the MCP connector, the beta Messages API feature that connects Claude to remote Model Context Protocol (MCP) servers, an `mcp_toolset` can start from "everything off" and name the exceptions:

```json
{
  "type": "mcp_toolset",
  "mcp_server_name": "google-calendar-mcp",
  "default_config": {"enabled": false},
  "configs": {
    "search_events": {"enabled": true},
    "create_event": {"enabled": true}
  }
}
```

`default_config` covers the whole set, while each `configs` entry overrides it for one tool by name. Only `search_events` and `create_event` end up available, and any tool that `configs` does not enable remains disabled. The object goes in the request's `tools` array.